**Q: Where in my system prompt do Anthropic's advisor instructions belong? I was going to append them at the bottom, after my own notes on the advisor.**

Put them ahead of your notes. For the advisor tool (`advisor_20260301`, beta), prepend the suggested blocks to the executor's system prompt, before any other sentence that mentions the advisor. The executor is the faster model doing the task. The timing block, covering when to call, comes first. The block on how to treat the advice follows directly.

They exist because an unsteered executor tends to under-call the advisor in some domains, particularly coding. Use them when you want consistent timing and around two to three calls per coding task. A Claude Haiku 4.5 executor on predominantly coding or write-task workloads has an alternative block that replaces both.